**Two Polywhaler Scores Compared: Trade Score and Smart Money Score**

The Polywhaler plugin for Claude, which covers large trades on the prediction markets Polymarket and Kalshi, reports two different scores. One attaches to a purchase and the other ranks wallets.

| | Trade score | Smart Money Score |
|---|---|---|
| Applies to | One Polymarket buy | Wallets, which it ranks |
| Basis | Algorithmic estimate from public trading activity | Algorithmic estimate from public trading activity |
| A finding about a person? | No | No |
| Financial advice? | No | No |

**Trade score.** This score ranges from 0 to 100. It weighs the size of the stake placed on long odds, the kind of market, the share of the market's volume that the buy represents, the wallet's age and the timing. Polywhaler's listing stresses that the buy is what gets scored, not the trader. A routine bet by a specialist can earn a high number, and a high number is not evidence of insider trading.

**Smart Money Score.** Claude can list wallets in order of this score, report what those wallets are buying, and show net whale flow (the flow of large trades) by category. The Smart Money tools are `list_smart_money_leaderboard`, `list_smart_money_trades` and `get_smart_money_flow`.

Separate from both scores is Polywhaler's Bitcoin forecast, which has three tools of its own: `get_btc_forecast`, `list_btc_forecast_history` and `list_btc_forecast_markets`.